`course_id` and `course_title` identify the Claude Academy course on each enrollment returned by List Academy Enrollments, a beta Claude API endpoint:

```json
"course_id": "acco_tk9do23ky8ac",
"course_title": "Claude Code 101"
```

The `course_id` is a string with the `acco_` prefix. The `course_title` is the course's current title in English, and it is null when the course is no longer offered to the organization. The endpoint accepts an Admin API key with the `read:academy` scope and is for Claude Enterprise organizations only, not Claude Platform (Claude Console) organizations or organizations with HIPAA readiness enabled.